Runway judges its Claude-powered Runway Agent chiefly by one number: how much of their work people trust the agent with over time. New users typically try the agent on a single shot or a quick idea. Runway reads it as a sign that they rely on the agent for real work when they come back with bigger and more important projects. Full ads, multi-shot films and campaign variations are the examples given in Anthropic's customer story on Runway.